**Converting a Python dictionary to JSON for a Claude tool schema**

Conversion to JSON is the second step in generating a tool schema for Claude on Amazon Bedrock. It takes the Python dictionary of sample argument values and rewrites it in proper JSON format. The main difference is that Python's `True` becomes JSON's lowercase `true`. In the sample below, the other values stay the same.

```python
{"ids": [1], "profile": {"active": True}, "primary_id": "abc", "value": 20}
```

```json
{"ids": [1], "profile": {"active": true}, "primary_id": "abc", "value": 20}
```